**Q: What does "early" mean in the Claude Security plugin's Early Reachability Audit?**

A code path is "early" against a boundary when it is reachable before that boundary. The audit classifies every path by three boundaries:

1. **Authentication**, the point where the peer's identity is established under the program's own model.
2. **Interaction**, which concerns code that runs on receipt of attacker-controlled input with no action by the victim.
3. **Protocol state**, where the protocol permits a message type only after a transition but the implementation processes it sooner.

The term is always relative to a boundary, and each path is classified by which boundaries it is reachable before. All three yield inventory: sensitive or complex early code ranked for audit attention.